Devon works on a budgeting app that uses Claude through Google Cloud's Vertex AI. When Claude asks for two calculations at once, the second sometimes finishes first, and Devon has written extra sorting code out of worry that Claude will attach the answers to the wrong sums.

The ID system in Claude's tool use covers this. Every tool use block, meaning each request from Claude to run a function, has a unique ID, and each tool result block must carry the matching ID in `tool_use_id`. Suppose Claude sends `ab3` for 10 + 10 and `po9` for 30 + 30. The results can return in reverse order, shown here as Python dictionaries:

```python
{"type": "tool_result", "tool_use_id": "po9", "content": "60", "is_error": False}
{"type": "tool_result", "tool_use_id": "ab3", "content": "20", "is_error": False}
```

Claude pairs 60 with 30 + 30 and 20 with 10 + 10 by ID.